**Worked example: handling "Rate limit exceeded" in a Zoom Team Chat app**

Suppose a Team Chat integration sends 15 requests in one second on behalf of a single user. The Team Chat troubleshooting guide in the partner-built Zoom plugin (anthropics/knowledge-work-plugins) puts Zoom's limits at 10 requests per second per user and 100 requests per second per app. This burst is under the app limit but over the per-user limit, so it produces "Rate limit exceeded".

The guide's remedy is exponential backoff, in which each retry waits longer than the last:

```javascript
async function retryWithBackoff(fn, maxRetries = 3) {
  for (let i = 0; i < maxRetries; i++) {
    try {
      return await fn();
    } catch (error) {
      if (error.status === 429) {
        const delay = Math.pow(2, i) * 1000;
        await new Promise(resolve => setTimeout(resolve, delay));
      } else {
        throw error;
      }
    }
  }
  throw new Error('Max retries exceeded');
}
```

With the default of three tries, a call that keeps returning 429 waits 1000 ms after the first attempt, 2000 ms after the second and 4000 ms after the third, and then the function throws 'Max retries exceeded'. Any error with a status other than 429 is rethrown at once, with no wait.

If the failures continue, the guide points to the Zoom Developer Forum (devforum.zoom.us), GitHub Issues on zoom/chatbot-nodejs-quickstart and Developer Support (devsupport.zoom.us). The request should give the app type (General App OAuth), the full error text, a sanitized snippet with no credentials, steps to reproduce, and expected versus actual behavior.